Report it and read on: that is how a Go client treats an error streamed from a Claude Managed Agents session. Work may still be open afterward, so leaving the loop would mean missing whatever the session sends next. The event to match in the beta namespace of the Anthropic Go SDK is `anthropic.BetaManagedAgentsSessionErrorEvent`, and its text sits in `event.Error.Message`. Compare the two cases below, where only the second one exits the loop labeled `events`.

```go
case anthropic.BetaManagedAgentsSessionErrorEvent:
    fmt.Println("session error:", event.Error.Message) // no exit
case anthropic.BetaManagedAgentsSessionStatusTerminatedEvent:
    break events
```